**My code assumes a Claude reply is either plain text or a tool request, never both. Is that a safe assumption?**

It isn't. When Claude uses tools, one assistant message can contain both a text block, in which Claude explains what it is doing, and a tool use block, in which it requests a tool call.

The conversation history of the Python reminder example in the Claude Academy course on Claude with Google Cloud's Vertex AI shows this twice. The first assistant message pairs an explanation with a request for `add_duration_to_datetime`. After the tool result comes back, the next message again has text, plus a request for `set_reminder`. The course's `run_tools` function collects the `"tool_use"` blocks in a message and calls the `run_tool` dispatcher for each one.